**What counts as "another dimension" in a project report?**

*I group a cost report by project and want to add `cost_type`. Does any extra `group_by[]` entry push me into the stricter limits?*

Not every one, and `cost_type` doesn't. A dimension is something you group by. In the Usage and Cost Analytics API's project reporting beta (header `analytics-usage-cost-2026-08-24`), the limits on grouping by project or project tag depend on whether the request also has another dimension.

These are exempt from that count:

* `claude_project_id`
* project tags
* `cost_type`
* `token_type`

Every other dimension counts, including `model`. So project plus `cost_type` is treated as having no other dimension, and daily buckets can span 31 days. Project plus `model` has one, and the longest range drops to 3 days.